Anthropic's 2025 Economic Index found that the most expensive tasks had the highest usage rates. Businesses were deploying AI where model capabilities were strong and where automation created real economic value. The 2026 State of AI Agents Report sums this up as capability mattering more than cost, and says the finding suggests that technical decision makers should center their return on investment (ROI) calculation on business outcomes, not token costs.